**Small policy tweaks without a wave of approval requests**

Grace manages Claude Code centrally for a consultancy. She used to save up minor adjustments, such as flipping a harmless feature switch, and ship them together, because each change could make developers confirm the new configuration and then message her about it.

The relevant feature is server-managed settings, and the confirmation is the settings-approval prompt. Claude Code 2.1.218 (July 22, 2026) changed server-managed settings so that benign feature and cost toggles no longer triggered that prompt.

For developers on that version or later, Grace can stop batching changes of this kind and apply them when she needs them. The change covered benign feature and cost toggles specifically, so she should not assume that other kinds of settings skip the approval prompt.